# Worked example: CPT coding with and without a connector

Suppose an evaluator is testing the procedure-coding skill from Anthropic's Claude for Healthcare plugin on a sample encounter note that documents a lab test. The skill assigns CPT and HCPCS Level II procedure codes from such documentation. The outcomes below follow the behavior described in the skill's README.

**First run: no CPT connector.** The evaluator has installed the plugin and added nothing for CPT. No CPT data came with the skill, and none ships with its connector by default, because CPT descriptors are AMA-licensed (the AMA is the American Medical Association). Asked for a CPT code, the skill proposes one from model knowledge. It flags the proposal as pending verification against the user's licensed CPT source. The README notes that the standalone `cpt` skill takes the same posture.

**Second run: connector configured.** Now a `cpt_codes` connector is in place. The skill optionally uses this connector when one is configured, and it offers two tools: `cpt_search_codes` and `cpt_lookup_code`.

**A follow-up that falls outside the skill.** The evaluator next asks how many units are allowed under MUE (medically unlikely edit) limits and whether an NCCI (National Correct Coding Initiative) bundling edit applies. The skill covers neither topic. MUE units and NCCI bundling edits are excluded along with modifiers and payer-specific code substitutions, since all of them rest on payer rules that clinical documentation does not contain.

In both runs the plugin remains experimental and not validated for clinical use. It should not drive patient-care or coverage decisions without qualified human review.